# Annotated Listing: `client.beta.sessions.update` in the Python SDK

The call below changes the tools of one Claude Managed Agents session. It assumes an existing `client` and a `session` that is `idle` with no workflow run open.

```python
client.beta.sessions.update(
    session.id,
    agent={
        "tools": [
            {"type": "agent_toolset_20260401"},
            {"type": "mcp_toolset", "mcp_server_name": "linear"},
        ],
        "mcp_servers": [
            {"type": "url", "name": "linear", "url": "https://mcp.linear.app/sse"}
        ],
    },
)
```

**`client.beta.sessions`.** Update is one of the session operations, along with retrieve, list, archive and delete. All are in beta under the header `managed-agents-2026-04-01`, on the Claude API, Amazon Bedrock, Claude Platform on AWS, and Claude Models on Google Cloud (Anthropic managed).

**`session.id`.** The target is a session, so the change is session-local. No new agent version is created, and the underlying agent keeps its own configuration.

**`agent`.** The dictionary holds the two fields that a session can change after creation. Permission policies and per-tool web settings such as domain filters are covered by the same kind of update.

**`tools`.** After the call, the session has exactly these two entries. The list is a replacement, not an addition, which is why `agent_toolset_20260401` must be listed if the session is to keep it.

**`mcp_servers`.** This array declares an MCP server by URL and names it `linear`. The `mcp_toolset` entry points to it by repeating that name in `mcp_server_name`. Replacement applies here too: a server configured earlier and omitted from this array is gone from the session.

When the current entries matter, fetch the session with `GET`, edit the arrays it returns, and send them back with `POST`.